Sending messages straight to a Claude model and running agents on managed infrastructure are documented in two different references. For direct model interactions, the full specification is the Messages API reference at `https://platform.claude.com/docs/en/api/messages/create`. For the beta Agents, Sessions, and Environments endpoints, such as `POST /v1/agents`, `POST /v1/sessions`, and `POST /v1/environments`, the one to read is the Claude Managed Agents reference.